"Matching the text of an error" appears among the design mistakes in the CLAUDE.md contributor guide of anthropics/anthropic-sdk-python, Anthropic's Python SDK. The rule is never to tell cases apart by matching text in a `TypeError` or in any other exception. The guide's stated reason is short: "That text changes without notice."